For most dev container setups that need the Claude Code CLI, the suggested `devcontainer.json` lists Node.js explicitly alongside Claude Code:

```json
"features": {
    "ghcr.io/devcontainers/features/node:1": {},
    "ghcr.io/anthropics/devcontainer-features/claude-code:1": {}
}
```

The first entry is the Node.js feature and the second is the Claude Code feature, each with an empty object. This pairing is the recommendation made in the README of `claude-code`, the Dev Container Feature in the anthropics/devcontainer-features repository.